Tomás built a prototype on his previous team's account that sent thousands of requests as one bulk job, reused uploaded documents and had Claude retrieve web pages by address. He is now porting it to his employer's HIPAA-ready API organization on Claude Platform and finds that those pieces can't be reached.

This is expected. On a HIPAA-ready API organization, five features are not covered under Anthropic's Business Associate Agreement (BAA) and are also not accessible to HIPAA-ready API users: the Batch API, the Files API (beta), the Skills API (beta), Code Execution and Web Fetch. Tomás has to redesign without them. The Messages API is an Eligible Service under the BAA, and its covered features, under BAA versions accepted after 4/1/26, are prompt caching, structured outputs, memory, web search, the bash tool and the text editor tool.